A theater's rehearsal-scheduling agent used to ask a stronger model to review each weekly plan and sent room bookings to two helpers. Since the developer switched its type from `coordinator`, sending nothing else, it has done neither in new sessions.

In Claude Managed Agents (beta), the update that moves an agent to `multiagent_20261001` replaces the whole `multiagent` block, and omitted settings take their defaults. A missing `advisor`, the model consulted for guidance, is disabled. A missing `subagents.predefined_agents` becomes an empty list. The migration needed both:

```json
{
  "multiagent": {
    "type": "multiagent_20261001",
    "subagents": {
      "type": "enabled",
      "predefined_agents": [
        { "type": "agent", "id": "agent_01J8XkN5uT3vHpLqRfWdY2" },
        { "type": "agent", "id": "agent_01HqR2k7vXbZ9mNpL3wYcT" }
      ]
    },
    "advisor": { "type": "enabled", "model": "claude-opus-5-6" }
  }
}
```

He can restore them now with another update and then create a new session. This type and advisor models are unavailable on Amazon Bedrock.